# Design Note: What Listeners Gain from UI State and Components

The UI State and Components Specification for the TypeScript email-agent demo (`anthropics/claude-agent-sdk-demos`) keeps data apart from presentation. Scripts write persistent UI state, and React components render it in the chat. Listeners, the scripts that handle email events such as an arriving message, receive two additions under this proposal.

The first is on the input side. `ListenerContext` gains `uiState`, matching the operations already specified for `ActionContext`. An action and a listener can therefore read and update the same stored object.

The second is on the output side, and it is deliberately small:

```typescript
interface ListenerResult {
  executed: boolean;
  reason: string;
  actions?: string[];
  components?: ComponentInstance[];
}

interface ComponentInstance {
  instanceId: string;
  componentId: string;
  stateId: string;
}
```

The mandatory pair `executed` and `reason` stays as it was, as does the optional `actions` list of email actions performed. Only `components` is new, and it is optional. A `ComponentInstance` gives a unique ID for one render, names the component template, and names the state it binds to. The field is meant for a listener that wants to tell the user something visually.

That leaves a listener two ways to reach the user. The existing `notify(message: string): void` on the context sends a text notification. Returning `components` shows rendered state, for example a spending chart:

```typescript
return {
  executed: true,
  reason: "Tracked expense",
  components: [{
    instanceId: `comp_${Date.now()}`,
    componentId: 'spending_chart',
    stateId: 'financial_dashboard'
  }]
};
```

The sample Finance Email Tracker omits `components` and returns only `executed`, `reason` and `actions` on success.